A memory store in Claude Managed Agents (beta) is persistent memory scoped to a workspace. Its contents survive across sessions, so information written during one session is still available after that session ends. A store holds memories, which are individual text documents. Stores are managed through the Claude API under `/v1/memory_stores`, and through `client.beta.memory_stores.*` in the Python and TypeScript SDKs.